Prompts carried over from Claude Sonnet 5 to Claude Sonnet 5.5 meet a model that differs in tool-call handling, tool use in chat and user messages that arrive mid-turn. Further differences concern JSON output on reasoning tasks, running without up-front thinking, verification in coding work and complex visual inputs. Initiative and scope, effort calibration, progress updates for users and safeguard refusals complete the list. Anthropic gathers this material in "Prompting Claude Sonnet 5.5".